# Evidence brief: three tests of delegation with Claude Fable 5

An orchestrator architecture on the Claude Platform uses one model to direct a job and another, the worker, to carry out delegated parts. Anthropic measured it against a single model three times on search and browsing work, with one favorable result and two unfavorable ones.

**Favorable: routine problems with occasional expensive runs.** Ten problems from BrowseComp, a benchmark for browsing agents, were run both ways.

| USD per run | Claude Fable 5 orchestrator with one Claude Sonnet 5 worker | Claude Fable 5 alone |
| --- | --- | --- |
| Average | $6.45 | $11.99 |
| 90th percentile | $12 | $33 |
| Most expensive | $42 | $84 |

Two cautions apply. The ten were chosen because both configurations had already solved them, and the delegated column reuses the runs from that selection. The delegated numbers also carry a measurement band of about 20%.

**Unfavorable: harder browsing.** Across the full BrowseComp set, which is more difficult, Claude Fable 5 by itself matched the accuracy of the orchestrator configuration tested there, and its cost was lower by 22% to 30%.

**Unfavorable: wide and deep search.** DeepWideSearch has 220 questions over 15 domains, each requiring many rows to be collected and multi-hop retrieval. Turning down effort, the per-request level that trades cost for intelligence, was sufficient here. At `low`, Claude Fable 5 performed as well as an orchestrator with a Claude Sonnet 5 worker for 29% less. Time per problem was 4.5 minutes, where the default effort took 7.9.

For a team weighing the design, the comparison should include the single model at `low` and should report tail cost alongside the average.